**`unknown_error` among the outcomes of unlisted workflow limits**

`unknown_error` can end a workflow run, the execution of an agent-written program in Claude Managed Agents (beta), that goes over one of the server's undocumented limits after starting. Two related cases turn out differently. A workflow already over such a limit when the agent starts it is refused, so no run exists. One found after the start to break a workflow rule that isn't a limit can end with `program_error`. In all three cases the client gets a `workflow_run.error`.